A chat interface written in Rust can show words as they come in by streaming the reply. With the Anthropic Rust SDK, currently in beta, each event is fetched by `stream.try_next().await?`, and its text is taken with `if let Some(text) = event.text_delta()`, because that method returns an `Option`. The stream itself comes from sending the Claude API request with `client.messages().create_stream(params)` instead of `create(params)`.